Three homepage conditions apply before you publish a Linked billing app, part of the Claude Platform OAuth beta. It must be set, either in the **Prove your domain** checklist step or on the **Appearance** tab of the Claude Console. It must be on a domain of your own, which rules out a hosting service's shared domain. And you must be able to change that domain's DNS records, a condition that drops away if your organization has already proven the domain.